Anthropic's "Common workflow patterns for AI agents—and when to use them" (March 5, 2026) gives three examples where evaluator-optimizer workflows work well. In API documentation, the generator agent writes the docs and the evaluator agent checks them for completeness, clarity and accuracy against the codebase. In customer communications, the generator drafts an email and the evaluator assesses tone and policy compliance. In SQL query production, the generator writes the query and the evaluator checks for efficiency and security issues.